Existing sign-ins don't immediately reflect a new `billing_group_tag` on a Claude apps gateway, so spend from a developer who signed in earlier can be logged without a group. Gateway and developer machines need Claude Code v2.1.327 or later for this feature, and there are two ways to close the gap. The admin can wait up to `session.ttl_hours` for sign-ins to renew, or each developer can sign in again in Claude Code with `/login`.